Heating technicians photograph a boiler's rating plate and ask a troubleshooting agent what they are looking at. The developer of this field-service app has uploaded the photos to a self-hosted Claude Managed Agents server and wonders whether she needs her own step that pulls out the text and pastes it into the prompt.

She does not need that step to get the photo in front of the model. With the Files API (in preview on self-hosted servers, and off until a file store is configured), a message can use an uploaded file in an `image` or `document` block. When it does, the server includes that file in the session's model requests.

The plate photo goes in an `image` block and the boiler's service manual in a `document` block. The request must carry the `self-hosted-files-2026-12-09` beta, because the server answers `400` when a file is used without it.